**How do I add an existing user to one of my organization's Workspaces through the API?**

Call the Claude API's Create Workspace Member endpoint, which is listed among the beta organization endpoints. It takes a user, makes that user a member of a Workspace, and gives the member the role you specify. The method is POST and the path is:

```
POST /v1/organizations/workspaces/{workspace_id}/members
```

Replace `{workspace_id}` with the ID of the Workspace that the person should join. The JSON body names the user in `user_id` and the role in `workspace_role`. When the call succeeds, you get back a Workspace Member object that reports the user, the Workspace and the member's role.